# Keeping Claude Enterprise seats after moving to Claude Desktop on 3P

A Claude Enterprise organization can be reduced in size instead of closed when a company moves to Claude Desktop on 3P, the desktop app on a third-party inference provider. This is the recommended course if some work has to stay behind, for example work under an access program that the cloud provider doesn't support yet, or users who need the Claude mobile apps. The organization keeps the seats for that work.